**Can someone give me the full checklist, in order, for deciding whether a streamed Claude tool turn may continue?**

For the TypeScript tool runner (`client.beta.messages.toolRunner` with `stream: true`), four tests follow `finalMessage()` on every turn:

```typescript
class TruncatedToolInput extends Error {} // your own class

const message = await messageStream.finalMessage();
const hasToolUse = message.content.some((b) => b.type === "tool_use");
if (message.stop_reason === "refusal") break;
if (hasToolUse && message.stop_reason === "end_turn") break;
if (hasToolUse && message.stop_reason !== "tool_use" && message.stop_reason !== "pause_turn") {
  throw new TruncatedToolInput(`tool input cut off by ${message.stop_reason}`);
}
if ((message.stop_reason as string) === "schema_enforcement_failed") {
  throw new TruncatedToolInput("output never matched the schema");
}
```

A refusal exits first. Next, `end_turn` combined with a `tool_use` block exits. Third, a tool call under any stop reason except `tool_use` or `pause_turn` throws. Last, `schema_enforcement_failed` throws. A turn that clears all four carries on normally.